**Archive the default workspace to keep it out of reports?**

*Our Claude Platform dashboards show spend under a `wrkspc_` ID that turned out to be the default workspace. I figured I'd archive it, or at least relabel it something obvious. Possible?*

Neither action is available. Every Claude Platform organization has a default workspace, and it cannot be renamed, archived, or deleted.

The ID on your dashboards is expected. The Usage and Cost Analytics API reports usage and costs in the default workspace under that workspace's own ID, which has the `wrkspc_` prefix like any other. Only the legacy Usage and Cost API differs, showing `null` for its `workspace_id`. If you want a friendlier label, map that ID to a name in your own dashboard code.